**Q: How do I make an MCP tool show a UI when it's called, and how does the UI get the tool's output?**

With MCP Apps in TypeScript, you register the tool through `registerAppTool` and give it the `_meta.ui.resourceUri` field. Here `server` is an `McpServer` instance:

```typescript
import { registerAppTool } from "@modelcontextprotocol/ext-apps/server";

const resourceUri = "ui://get-time/mcp-app.html";

registerAppTool(
  server,
  "get-time",
  {
    title: "Get Time",
    description: "Returns the current server time.",
    _meta: { ui: { resourceUri } },
  },
  async () => ({
    content: [{ type: "text", text: new Date().toISOString() }],
  }),
);
```

When the host calls `get-time`, the UI is fetched and rendered, and the tool result is passed to it upon arrival. The server also has to register a resource handler, using `registerAppResource`, that serves the HTML for that URI.